**Getting the content of one Artifact version**

A client that needs a single published version of an Artifact from the Claude Compliance API receives it as a chunked stream whose size no `Content-Length` header announces. Only the version's own content comes through. Data saved during use and separately uploaded files, which some Artifacts store apart from their versions' files, are absent, and a ZIP download's index (`files.json`) gives no trace of them under `files` or `omitted_files`. The operation is Download Code Artifact Version Content, called as `GET /v1/compliance/apps/code/artifacts/{artifact_id}/versions/{version_id}`.